**What to verify first when classification cites come from training knowledge**

When a worker-classification analysis was produced without a connected research tool, four items deserve the reviewer's first spot-check. One is how the ABC test is codified. Another is state carve-out subsections, such as California Labor Code §§ 2775/2776/2783. The remaining two are the number of elements in business-to-business (B2B) exemptions and the selection of the test for each legal purpose. These are identified as the highest-fabrication pinpoints by the worker-classification skill in the employment-legal plugin of Anthropic's claude-for-legal repository.